**Why a Group Policy can stop Claude Desktop's virtual machine**

Defining **Log on as a service** in Group Policy overwrites whichever accounts held that right on a Windows device; the entries are not merged. This matters for Claude Desktop, because its virtual machine fails to start unless a particular built-in group holds the right. Two policy states cause the failure: the group is missing from the granted list, or it appears under **Deny log on as a service**. The group in question has the SID `S-1-5-83-0` and the name `NT VIRTUAL MACHINE\Virtual Machines`.